An operations dashboard for a warehouse has a "dismiss this helper" button. It works when the helper agent is paused waiting for approval, but fails when the helper is in the middle of a task.

That matches the archiving rule in Claude Managed Agents, which is in beta. Each agent in a multiagent session runs in a session thread, and archiving succeeds only when that thread is `idle`. A thread stopped on `requires_action`, meaning it waits on your client, is treated as idle and can be archived straight away. A running thread needs a `user.interrupt` event first.

The button's Python SDK handler for a running thread sends the interrupt, then archives:

```python
client.beta.sessions.events.send(
    session.id,
    events=[{"type": "user.interrupt", "session_thread_id": thread.id}],
)
archived = client.beta.sessions.threads.archive(thread.id, session_id=session.id)
print(archived.status, archived.archived_at)
```

Keep `session_thread_id` in the event, because leaving it out interrupts every non-archived thread in the session.